**Q: During our Entra SSO mess, a bunch of employees ended up with free personal Claude accounts. How do we get rid of those and stop it happening again?**

Contact Claude's Support team to remove them. These rogue free accounts can appear when organization creation wasn't restricted while Microsoft Entra ID was sending different emails through SCIM provisioning and single sign-on (SSO), a problem on Enterprise plans and Console organizations using SCIM. To prevent a repeat, enable "Restrict organization creation" in your organization's Identity and access settings. With that setting on, a person whose login has no matching seat sees a clear error instead of landing on a personal account.